**`methods` in a Claude Tag domain entry**

`methods` lists the HTTP methods that a Bundle's domain entry allows or blocks in the Claude Tag API (beta, Claude Enterprise only). It takes `GET`, `HEAD`, `POST`, `PUT`, `PATCH`, `DELETE` and `OPTIONS`. A block entry blocks only what it lists, so one naming all seven still doesn't block another method, such as `PROPFIND`. Set the field to `null` to block every method:

```json
{
  "match": {"hosts": ["example.com"], "methods": null},
  "action": {"type": "block"}
}
```